A developer enabling an experimental Claude API feature will usually pass a string made of a few hyphenated words followed by a date. In the Python SDK call below, that string turns on the context editing beta:

```python
client = Anthropic()

response = client.beta.messages.create(
    model="claude-opus-5-6",
    max_tokens=1024,
    messages=[{"role": "user", "content": "Hello, Claude"}],
    betas=["context-management-2025-06-27"],
)
```

Values such as `context-management-2025-06-27` are beta feature names, and their typical naming convention is written `feature-name-YYYY-MM-DD`.